**Porting a Python script to Go. What's the equivalent of `client.beta.sessions.resources.list()` for Claude Managed Agents, and is there a CLI command for a quick check?**

In Go, call `client.Beta.Sessions.Resources.List()`. From the command line, run `ant beta:sessions:resources list`. Both reach `GET /v1/sessions/{session_id}/resources`, the Claude Managed Agents endpoint that lists a session's resources, such as mounted GitHub repositories, along with their IDs. The call in each SDK is:

| Language | Call |
| --- | --- |
| Python, TypeScript, Ruby | `client.beta.sessions.resources.list()` |
| Go, C# | `client.Beta.Sessions.Resources.List()` |
| Java, Rust | `client.beta().sessions().resources().list()` |
| PHP | `$client->beta->sessions->resources->list()` |
| CLI | `ant beta:sessions:resources list` |

Go and C# name the resource identifier `ID` rather than `id`. Managed Agents is in beta, with the header `managed-agents-2026-04-01`.